**I was going through the contents of the AI School by MakeBox plugin and I think school-mentor shows up twice. Did I read that correctly?**

Yes, the name appears twice. The plugin's Claude marketplace page lists four components together: `lesson-navigator`, `mentor-requests`, `project-starter` and `school-mentor`. A separate entry follows, also called `school-mentor`, and it has its own description. The first one onboards a learner to AI School by MakeBox and guides them along their personal learning path. The second is described as a "Patient AI-school mentor for AI School by MakeBox" and is intended for guided sessions. That makes five entries under four distinct names, in addition to the Makebox AI School connection to `school.makebox.ai`.